A `signature`, the encrypted full thinking in a Claude API thinking block, is portable between platforms: one produced on one platform works on another. Portability between accounts is narrower. For some models, a thinking block works only in the account that generated it or in an account linked to that one, so cross-platform support doesn't imply that any account can reuse any block.